Enterprise Frontier Safeguards (EFS, in beta) on Claude Platform involves three roles. A cloud admin runs a setup file from the Claude Console that creates the bucket and a key and gives Anthropic access, for Amazon S3 or Google Cloud Storage. An Organization Admin works in the Claude Console to connect the bucket, turn on EFS for each workspace, and attach any key. The organization's reviewers review Safety Cases.